Two requests leave the same back end for the Claude API. The first is an internal evaluation run that says nothing about who pays. The second is marked so that a customer's linked Claude organization is charged. Only the second needs a beta header for Linked billing, the beta Claude Platform OAuth feature behind customer-paid usage. The difference is that the second request sends `billing_policy` and the first omits it. Any request that sends that field needs the header `user-profiles-billing-2026-10-01`.